The numbers in Sunita's company newsletter are buried in sentences. As head of customer success she can read that complaints fell and shipping sped up, yet nobody skimming the page would see the direction at a glance.

Her newsletter is an artifact, an interactive HTML page that Claude created, so she can continue the conversation and ask Claude to add visualizations made with Chart.js, a charting library. Her prompt names each dataset and says which chart type suits which purpose:

```
Add Chart.js visualizations: customer sentiment (positive vs issues,
4-week trend), engineering velocity (features shipped per week),
pipeline breakdown by stage with values. Use line charts for trends,
bar charts for comparisons.
```

Charts, tables and other visual elements make new data and trends immediately visible to readers.